**When a new AI model comes out I look at its public scores to decide whether to switch. Is that good enough for research use?**

According to Claude Academy's AI Fluency for Scientists course (beta), it is a weak guide, because public scores say little about your own work. The course recommends a personal benchmark, meaning a repeatable way to measure whether AI is getting better at the tasks you care about. The one you build in the course has five tasks, and it lets you tell in minutes whether a new model is better at your work. You also decide in advance what you will do when a model does improve. This is covered in the section "Set benchmarks for the progress that matters to you".